`testdino-releases` is a skill in the TestDino plugin, which is published in the GitHub repository anthropics/claude-plugins-community. TestDino's plugins connect Playwright, CI/CD and AI coding agents to test data through the TestDino MCP server. This particular skill applies when a user wants to browse, inspect, create, or update releases, also called milestones, in a TestDino project. It covers four tools: `list_releases`, `get_release`, `create_release`, and `update_release`.